Employee payloads from Gusto and QuickBooks Payroll contain dates of birth, SSN flags and home addresses, and a vendor or card record holds the full number, as Anthropic's small-business plugin points out. A field like these, which no output may reproduce, is to be read only for the step that requires it and dropped afterward. Copying it into working notes, repeating it back for confirmation and leaving it in a rendered page are all ruled out. The instruction appears in the plugin's shared personal-data file, `small-business/shared/personal-data.md`.